To see what an agent would have sent or posted before its real connector exists, a founder can read through a folder of JSON files that works like a queue of "what it would have done." One file records each would-be action, shaped exactly like the payload of the real call, and it is saved as `/mnt/session/outputs/outbox/<seq>-<action>.json`. Anthropic's launch-your-agent skill for Claude Code, which builds agents on Claude Managed Agents, calls this arrangement the outbox mock.